**Q: If a drawing leaves a tolerance off a feature, will Claude fill in a sensible default while quoting?**

No. The `rfq-to-quote` skill of the Claude for Manufacturing plugin sets a rule for every geometry path (each way of obtaining a line's estimating model): tolerances are read, never inferred. Applying a general-note tolerance to a feature counts as reading, provided the feature cites the note. When the drawing gives no tolerance and no note covers the feature, Claude is told not to invent a value and to put the feature on the `unreadables` list.

Two more rules hold on every path. Each one passes an integrity check before and after its CAD step, and each one stops at Gate 3, where an estimator reviews the draft.